# Worked example: finding every location before confirming zero data retention for Claude Opus 5.5

The procedure for zero data retention with Claude Opus 5.5 on Google Cloud's Agent Platform (formerly Vertex AI) covers every location and every model that Claude Code sessions use. Consider this configuration:

```bash
export CLOUD_ML_REGION=global
export VERTEX_REGION_CLAUDE_HAIKU_4_5=us-east5
export VERTEX_REGION_CLAUDE_4_6_SONNET=europe-west1
```

The last two lines are per-model overrides. With `CLOUD_ML_REGION=global`, a `VERTEX_REGION_CLAUDE_*` variable gives a region to a model that doesn't support global endpoints. Most model versions have one, and Model Garden shows which models are regional only. Three locations are named here: `global`, `us-east5`, and `europe-west1`.

Two project settings allow Opus 5.5 requests to be stored while they are on for that model: data sharing and **Enable advanced AI capabilities**. Selecting Opus 5.5 doesn't deliver zero data retention by itself, so the work proceeds in this order.

First comes a check for Cyber Verification Program access. If the project has it, the account team must be asked before either setting changes.

Next, both settings are turned off in every location in use. That applies to Opus 5.5 and to the other models that sessions use, and auto mode's classifier model is one such case.

Third, the Anthropic account team is asked to confirm that zero data retention is in effect in the project for Opus 5.5 and those other models.

Only after that confirmation is the model set to `claude-opus-5-5`. It remains there until the account team confirms that the project can use Claude Opus 5.6, the default Opus model, with zero data retention.